**How the SDK thread helper rebuilds after a fallback**

The SDK thread helper, which manages Claude API message threads (beta) for you, responds to a fallback model's answer by sending the full conversation in a new create request with `model`, `fallbacks`, and the other parameters unchanged. You can do the same by hand. The API stores the new thread only if the model you requested is the one that answers. Should a fallback model answer again, the next turn needs another full create request. Sticky routing, which might send such requests straight to the fallback model, can stretch this to every turn.